**I'm about to start the prompt evaluation lessons in Claude Academy's "Claude with Amazon Bedrock" course. What's the example prompt supposed to do? I assumed it was a chatbot that explains AWS concepts.**

Explanations are the one thing it is meant to leave out. The example prompt takes a user's task description and returns AWS-specific code in one of three forms: Python code, a JSON configuration, or a regular expression. Its key requirement is that Claude's response contains only the requested code, with no headers, footers, or explanations. Given a task such as "Create a Python function to extract the AWS account ID from an ARN", the goal is a response made up of the Python function alone. That requirement is the goal the course defines before it generates any test data.